**What is the Enterpret thing I see in the Claude marketplace?**

Enterpret is a listing in the Claude marketplace that links an Enterpret account to Claude. Once the connection is in place, you can use Claude to analyze customer feedback and voice of customer data, meaning the things your customers say about your product and service. The listing carries the tagline "Get answers from unified feedback of your customers," which sums up the idea: feedback that Enterpret has gathered in one place becomes something you can question from inside a Claude conversation. The listing page has an "Add to Claude" button for setting it up.